Priya, a freelance web developer, installed a plugin in Claude Code that includes a code-reviewing helper. She is now hunting for the file so she can copy it somewhere and switch it on.

No copying is needed. Subagents are specialized AI assistants that handle a task in their own context window, and the ones that come from installed plugins are called plugin subagents. Claude Code loads them automatically, alongside the custom subagents Priya wrote herself. To find the new helper, she uses the @-mention typeahead, where plugin subagents appear under their scoped name: the plugin's name, a colon, then the agent, such as `my-plugin:reviewer`.

Plugin subagents are available where the plugin is enabled. They have one limit: Claude Code ignores the `hooks`, `mcpServers` and `permissionMode` frontmatter fields in an agent loaded from a plugin.